You follow the link https://platform.claude.com/data-controls/retention#encryption-keys to start registering an AWS KMS key on Claude Platform, the Data retention page loads in the Claude Console, and **Encryption keys** is nowhere in view. The thing to change is the dropdown menu at the top of the page. To bring up the section for customer-managed encryption keys (CMEK), open that menu and pick **Organization**.